Workers in self-hosted Claude Managed Agents are the programs that run an agent's shell and file tools, and their network reach is separate from the server's. The fixed list of destinations that the server connects to does not apply to them. A worker has whatever network access you allow the container, VM or other sandbox that it runs in, and each command that an agent runs through it shares that access.